**Snapshot tests flake on strict tool arguments**

*I compare the raw tool input string against a saved snapshot. With `strict: true`, I expected Claude to emit properties in schema order every time. Values match, yet tests fail.*

Strict tool use makes no ordering promise: properties in strict tool inputs can appear in any order. JSON outputs, the other form of Claude structured outputs, give a partial guarantee. Required properties keep the order of your schema's `properties`, while optional properties can appear in any position with most schemas.

Parse the JSON and compare values by key instead of comparing strings. Apply the same rule to production code, and never read a value by its position.